A tech lead notices that a coding agent keeps producing changes that ignore how her system is meant to be structured. The rules live only in her head, and she repeats them in every review.

Andy Fang, co-founder of DoorDash, said in an "Office Hours with Boris Cherny" conversation that it pays off to make an upfront investment in setting up a codebase to be agent-friendly. In one of DoorDash's successful examples, the tech lead jotted down the architectural principles he cared about for a particular codebase, a couple dozen and maybe 50-plus of them. He put them in markdown files within the GitHub repository so that they could be referenced while the agent was coding. Fang called the result "super helpful."

She could do the same by listing her principles and committing them as markdown files alongside the code.